**Did Anthropic add API credits to Claude subscriptions at some point? When was that?**

Yes. On October 7, 2026, Anthropic posted an entry in the Claude changelog titled "Monthly API credits now come with Max, Ultra, and Team plans." The entry says that those three plans include monthly credits for the Claude Platform, which subscribers can use to run their own apps and agents. The amounts are $100 a month on Max, $200 a month on Ultra, and on Team $20 per Standard seat and $100 per Premium seat, pooled and capped at $500 a month. Subscribers claim the credits by linking a Claude Console organization.